Sofia, a freelance web developer, started a long conversation in Claude Code while signed in to her Claude plan. She has since switched to an API key from the Console for a client project, and when she returns to that conversation it stops instead of continuing.

This behavior came with Claude Code 2.1.348, which changed VS Code and `claude -p` to stop before a Claude plan's chat continues on a Console API key.

The way forward depends on where she is working. In VS Code, she runs `/fork`. With `claude -p`, she passes one of two flags, `--fork-session` or `--allow-account-switch`:

```
claude -p --fork-session
claude -p --allow-account-switch
```

Either flag is enough for `claude -p` to go on, while `/fork` is the route given for VS Code.